A workflow that wants to link to the pull request produced by a plugin SHA refresh needs its address, and it must allow for runs in which no entry was bumped. In the `bump-plugin-shas` composite action from `anthropics/claude-plugins-community`, one output covers both cases: it holds the bump pull request's URL, and it is left empty when there was nothing to bump. That output is named `pr-url`.